Picking a model for an agent whose tools run in your own sandbox starts with checking its ID. The Haiku options are `claude-haiku-4-5-20251001` and `claude-haiku-5-5`. Sonnet offers `claude-sonnet-4-6`, `claude-sonnet-5`, `claude-sonnet-5-5` and `claude-sonnet-5-6`. Opus covers `claude-opus-4-5-20251101`, `claude-opus-4-6`, `claude-opus-4-7`, `claude-opus-4-8`, `claude-opus-5`, `claude-opus-5-5` and `claude-opus-5-6`. Mythos includes `claude-mythos-preview`, `claude-mythos-5`, `claude-mythos-5-1` and `claude-mythos-5-2`, and Fable includes `claude-fable-5`, `claude-fable-5-1` and `claude-fable-5-2`. These IDs make up the supported models for self-hosted sandboxes in Claude Managed Agents, a beta feature.